# Five misconceptions about Claude's usage and cost reporting

**"The Claude Enterprise report endpoints are being taken away, so we must migrate."** `usage_report`, `cost_report`, `user_usage_report` and `user_cost_report` under `/v1/organizations/analytics/` are marked legacy and are still supported. A Claude Enterprise organization that does move to the beta Usage and Cost Analytics API (`/analytics/usage` and `/analytics/cost`) keeps its key and adds a single header, `anthropic-beta: analytics-usage-cost-2026-08-24`.

**"The legacy bucketed reports show everything."** Each time bucket in `usage_report` and `cost_report` holds its top 100 groups at most. The Usage and Cost Analytics API returns a row for every combination that has data.

**"The new endpoints are the same data under new names."** They add capabilities for Claude Enterprise organizations. `actor` (the identity behind a request) or `actor_type` can be grouped with other dimensions on both usage and cost. Rows can be ranked by a chosen metric across the whole range or ordered by time bucket. One integration serves Claude Console organizations too. Organizations with access to project tags also get usage and cost by claude.ai project and project tag.

**"The default workspace has no ID."** In a Claude Console organization it has an ordinary `wrkspc_` ID. The Usage and Cost Analytics API puts that ID in `workspace_id` and accepts it in `workspace_ids[]`. The confusion arises because List Workspaces omits the default workspace unless the call includes `include_default=true`.

**"Only one API reports Claude Code per user."** Claude Console organizations have two. Besides the Usage and Cost Analytics API, the Claude Code Analytics API reports each user's Claude Code activity along with an estimated cost.